`new_otlp_endpoint` and `previous_otlp_endpoint` belong to `org_cowork_otlp_settings_updated`, the Claude Compliance API activity for updates to Cowork OpenTelemetry export settings. They hold the export endpoint after and before the change, reduced to its scheme, host and port, as in `https://collector.example.com:4318`. The path, query string, user name and password are not recorded. As a result, the two fields can show the same value although the endpoint changed, for example when only its path was edited.